**Q: In the `/runbook` template from Anthropic's Operations plugin, Prerequisites and Verification are both checklists, correct?**

Correct, both are written as Markdown checkbox lists. Prerequisites comes before the procedure and covers three kinds of need: access or permissions, tools or systems, and data or inputs.

```markdown
### Prerequisites
- [ ] [Access or permission needed]
- [ ] [Tool or system required]
- [ ] [Data or input needed]
```

Verification follows the procedure and lists how to confirm that the task completed successfully and what to check.

```markdown
### Verification
- [ ] [How to confirm the task completed successfully]
- [ ] [What to check]
```

Both appear in the runbook skill in the anthropics/knowledge-work-plugins repository.